A product designer is prototyping in a Claude Code cloud session. Early on she allowed a build command for the rest of the session, yet hours later Claude asks permission for that same command. She suspects that her approval was lost by mistake.

A move to a new worker is a likely explanation. Claude Code 2.1.319 (November 6, 2026) changed cloud sessions to drop session-scoped allow rules, the approvals that apply to one session only, at a move to a new worker when the session's deny and ask rules can't all be kept. The user may then be asked again.

The drop is conditional on those deny and ask rules not all being kept. When the prompt reappears, she reviews the command and approves it again.